The **Enterprise Frontier Safeguards** card can be selected at two points on Claude Models on Google Cloud (Anthropic managed), where the feature is in beta. If it's selectable while you create the workspace in the Claude Console, choose it along with your bucket under both storage settings and any key. If it isn't, create the workspace, open the Data retention page, switch from **Organization** to that workspace, and select the card there. Organizations with Legacy Zero Data Retention (ZDR) can't take the second path: they don't create the workspace when the card isn't selectable.